**Am I right that connecting Claude to my solstone journal doesn't have to mean showing it everything?**

Yes. According to solstone's listing in the Claude marketplace, you decide what Claude can see through the solstone connector, the link that lets Claude work from your personal journal. You can open up all of the journal or just parts of it. The listing describes two further controls. Every request Claude makes shows up in your journal, so you can look at what it asked for. You can also disconnect at any time.